More than a month of manual Excel work was once needed for portfolio-level synthesis, according to a senior program coordinator, who said it became available immediately. For one program user, a full day spent preparing analysis and slides for senior management dropped to under 30 minutes. Both reports came out of the health data pilot that the International Rescue Committee ran with Claude Enterprise.